**How to Launch with One Agent and Leave Room to Expand**

These steps apply the advice in Anthropic's guide "Building Effective AI Agents" for teams with a deadline or a multi-year plan.

1. **Begin with a single agent if time to market is pressing.** According to the guide, a single agent can be deployed in weeks, whereas multi-agent systems take months to get right. Plan an evolution path alongside the launch.

2. **Confirm that the task suits one agent.** The guide lists code review and basic development tasks, routine analysis and reporting, document processing with clear business rules, and customer service processes for well-defined product categories as the best fits.

3. **Use a sequential workflow for staged work.** This pattern, which runs steps in a defined order, works best for multi-step approval processes, data transformation and validation, compliance checking with multiple criteria, and content creation pipelines (draft → review → publish).

4. **Design for modular evolution if the initiative is long-term.** For a multi-year effort, give the first single agent interfaces that support adding more agents later. Keep user experiences consistent while building the capability to change the backend architecture as requirements grow.

5. **Sketch the later phases.** The guide's example of an unnamed e-commerce platform runs through five. The platform proved value with a single agent for customer inquiries, and then introduced a routing pattern that separated order status, product questions and complaints. Specialized agents for each category with shared context came third, followed by a multi-agent system coordinating inventory, payment and shipping. The fifth phase added evaluator agents for quality assurance and continuous improvement.